# Release checklist for an SDK browser toolset deployment

Complete every row before your driver (the code that operates the browser for Claude) touches anything other than a throwaway browser. The checklist covers the beta browser toolset in the Python and TypeScript SDKs.

| Step | Done when | Applied by |
|---|---|---|
| 1. URL policy | Every `navigate` URL the task doesn't need is refused | SDK |
| 2. Request interception | The driver checks each request with the same rules | Your driver |
| 3. Egress policy | The container's network blocks what the driver can't see | Your deployment |
| 4. Uploads and downloads | Both are confined, or uploads are left off | SDK |
| 5. `confirm` | Consequential members (toolset actions) are gated | SDK |
| 6. Isolation | Each session has a dedicated container or VM for the browser host | Your deployment |

"SDK" means that the SDK enforces the policies and the callable you pass to it. You still have to pass them.

**Sign-off note for step 1.** Look at the value that reaches the constructor. With `url_policy=None` in Python or `urlPolicy: null` in TypeScript, the SDK refuses every `navigate` to a URL, which keeps an empty configuration value from disabling checks by accident. A TypeScript `undefined` behaves differently: the option counts as not passed, and no URL is checked.

**Sign-off note for step 3.** Passing step 1 doesn't keep the browser off sensitive addresses. A clicked link or a redirect can still lead to loopback (`localhost`, `127.0.0.1`), to private network ranges, or to link-local addresses, including the cloud metadata address `169.254.169.254`. Egress rules on the container can block the link-local and private destinations. Loopback is out of reach for any rule enforced outside the container.